A junior developer at a finance newsletter has defined typed Python classes for stock trades and loaded a screenshot of a fund email. What he lacks is the wording that tells Claude, through LlamaIndex, what to extract and in which format to answer.

The Claude Cookbook "Multi-modal" notebook from March 8, 2024 provides a working instruction in a variable named `prompt_template_str`:

```python
prompt_template_str = """\
Can you get the stock information in the image \
and return the answer? Pick just one fund.
Make sure the answer is a JSON format corresponding to a Pydantic schema. The Pydantic schema is given below.
"""
```

The template asks for the image's stock information, narrows the answer to one fund, and closes by requiring JSON that corresponds to a Pydantic schema (a class with typed fields). He passes it to `MultiModalLLMCompletionProgram.from_defaults`, LlamaIndex's structured output program, together with an `AnthropicMultiModal` instance and his schema class.